**Q: We're changing identity providers at work and our Claude organization already uses single sign-on. Is there a proper way to move over, or do I just start from scratch?**

There is a set migration procedure for moving a Claude or Claude Console organization from one identity provider (IdP) to another, and it is designed to preserve user access and avoid disruption. In outline, you stop provisioning from the old IdP, remove its SCIM directory (if you use SCIM) and its single sign-on (SSO) connection, then configure the new IdP.

The procedure applies only to organizations that already have SSO configured, which is your case. An organization setting up SSO for the first time follows the regular SSO setup steps instead. Expect users to be temporarily signed out during the migration.